# How to let Claude audit a project before moving it to Claude Sonnet 5.6

Splitting a migration into a read-only pass and an editing pass gives you a list of problems to review before any file changes.

**1. Sort the code by product.** The steps below concern Messages API code. Agents built on Claude Managed Agents follow their own procedure for switching models. Note each call's current model too, because the needed changes vary with it. Anything on a Sonnet model earlier than Claude Sonnet 4, Claude Sonnet 3.7 for instance, is treated as Claude Sonnet 4.

**2. Ask for a report only.**

```text
/claude-api list what breaks moving to claude-sonnet-5-6. Don’t edit code.
```

Claude checks what would break and leaves the files alone.

**3. Compare the report with known rejections.** For projects on Claude Sonnet 4.6, Claude Sonnet 4.5, Claude Sonnet 4 or Claude Haiku 4.5, look for thinking budgets and for the sampling parameters `temperature`, `top_p` and `top_k`. Claude Sonnet 5.6 answers these with errors. Projects on the last three of those models should also be searched for prefill, meaning a `messages` list that ends with a prefilled assistant turn, which fails as well.

**4. Check the dependencies.** The constant for Claude Sonnet 5.6 comes with the latest version of your SDK. If a framework or gateway rewrites requests depending on the model ID, move it to a release that knows `claude-sonnet-5-6`. Without that, it might send settings that the model refuses.

**5. Run the migration.**

```text
/claude-api migrate this project to claude-sonnet-5-6
```

This command migrates the existing project. Review the resulting changes against the report from step 2.